For specs, roadmap planning, user research synthesis, stakeholder updates and tracking competitors, a product manager using Claude can install a dedicated plugin. Its connectors, which wire Claude to outside tools, reach Figma, Amplitude, Pendo, Intercom, Fireflies, Slack, Notion, Jira, Linear, Asana, Monday and ClickUp. The plugin is product-management, from Anthropic's anthropics/knowledge-work-plugins repository.